**Decision guide: choosing a skill in the TDengine IDMP Plugin**

The TDengine IDMP Plugin for Claude packages its abilities as skills, each named for the area that it handles. The plugin includes `idmp-ai`, `idmp-analysis`, `idmp-annotation`, `idmp-attribute`, `idmp-dashboard` and `idmp-data`. For tasks on analyses, annotations, attributes or dashboards, start by identifying the object involved, then match it to the skill as the marketplace listing describes it.

**Is the object an analysis?** Choose `idmp-analysis`. It lists, searches, reads and resumes analyses. It also prepares the flow for creating one, with checks on path, trigger type, sub-template and output attributes.

**Is it an annotation on an element?** Choose `idmp-annotation`, which both reads and writes element annotations. The skill keeps element annotations separate from event annotations, so determine first which of the two kinds is meant.

**Does the task concern an attribute?** Choose `idmp-attribute`. Its uses are reading definitions and values, checking history, evaluating expressions, reserving names and safely writing test data.

**Is a dashboard being viewed or rearranged?** Choose `idmp-dashboard`. It lists dashboards, reads their details, updates layout and order, and templates stable dashboards. The dashboard lifecycle is kept separate from the panel lifecycle, so a request should make clear whether it concerns the dashboard or a panel.

The two remaining skills cover other ground: `idmp-ai` is the AI skill, and `idmp-data` is the import/export skill.